**One script: budget spreadsheet in, .xlsx saved**

*Can someone show the entire thing in Python, from request to saved spreadsheet, using Agent Skills?*

Call the Claude Messages API with Anthropic's `xlsx` Skill in `container` and the `code_execution_20250825` tool, which Skills require. Extract each file ID from the response, then use the Files API to fetch metadata and content and write the file under its reported name:

```python
client = anthropic.Anthropic()

response = client.messages.create(
    model="claude-opus-5-6",
    max_tokens=4096,
    container={
        "skills": [{"type": "anthropic", "skill_id": "xlsx", "version": "latest"}]
    },
    messages=[
        {
            "role": "user",
            "content": "Create an Excel file with a simple budget spreadsheet",
        }
    ],
    tools=[{"type": "code_execution_20250825", "name": "code_execution"}],
)

file_ids = []
for item in response.content:
    if item.type == "bash_code_execution_tool_result":
        content_item = item.content
        if content_item.type == "bash_code_execution_result":
            for file in content_item.content:
                file_ids.append(file.file_id)

for file_id in file_ids:
    file_metadata = client.files.retrieve_metadata(file_id=file_id)
    file_content = client.files.download(file_id=file_id)
    file_content.write_to_file(file_metadata.filename)
```